A code review bot built on Claude Opus 4.5 cannot fit a large repository into one request, so its developer splits the files into chunks by hand. The limit comes from the model: Claude Opus 4.5 has a 200K-token context window and 64K tokens of max output, at $5 input and $25 output per million tokens (MTok).

Later Opus versions give more room for the same price or less. Claude Opus 4.6, Opus 4.7, Opus 4.8 and Opus 5 also cost $5 / $25 per MTok, yet each has a 1M-token context window and a 128K max output. Claude Opus 5.5 has those larger limits at $4 / $20. These are all older models. The latest Opus, Claude Opus 5.6, also costs $4 / $20 with 1M context and 128K output, and defaulting to the latest models is recommended where possible.